The PostHog connector for Claude shows four experiment tools on its Claude marketplace page: `experiment-create`, `experiment-get`, `experiment-get-all` and `experiment-results-get`. Every one of the four names begins with the singular prefix `experiment-`. According to the listing, the connector lets users run and monitor experiments through natural conversation.